The ToolUniverse guide for Claude Code is what Claude Code users follow to set up ToolUniverse, the ecosystem of scientific tools that covers biological databases, chemical and drug databases, literature sources and prediction models. This route is separate from the one for individual users of the Claude Desktop App, who install a desktop extension from Settings > Extensions. Technical details of the integration are in ToolUniverse's MCP Server Documentation.